A mobile release assistant starts app builds that take minutes. So that Claude has something to do in the meantime, the developer wrote a home-made `check_build` tool, and Claude calls it over and over while the build is still going.

The async tools feature of the Claude Messages API has a wait tool for this. Async tools let the application answer the build call with `status: "running"` and send the outcome later, and using them requires declaring the wait tool in `tools`:

```json
{ "type": "wait_20261101", "name": "wait" }
```

Claude calls `wait` when it has nothing else to do or say until a result arrives. The application answers that call itself, so the waiting happens on the application's side. Here it holds the answer until the build finishes, then sends a result for `wait` along with the build's result.